The entry-points table and the open-questions list are the two parts of the threat model that the Claude Cookbook vulnerability detection agent (April 2026, Claude Agent SDK) singles out. On a real repository, the entry-points table is what would be partitioned across parallel find-agents, the agents that hunt for bugs. The open-questions list is the handoff from the bootstrap turn, where Claude drafts the model from code, to the interview with the application owner. The table's header is:

```
## 3. Entry points & trust boundaries
| entry_point | description | trust_boundary | reachable_assets |
```